To make clear what intellectual property license comes with a contribution, Anthropic, PBC says it must keep on file a signed agreement from every contributor to the Anthropic Terraform project, which it owns and manages. The document that sets out this requirement is the Individual Contributor License Agreement (CLA) v2.2, found in the file CLA.md of the anthropics/terraform-provider-anthropic repository on GitHub.